The Freshservice plugin for Claude has three onboarding tools and three offboarding tools on its Claude marketplace listing:

- Onboarding: `createOnboardingRequest`, `fetchOnboardingRequests`, `fetchOnboardingRequestForm`
- Offboarding: `createOffboardingRequest`, `fetchOffboardingRequests`, `fetchOffboardingRequestTickets`

The first two tools in each group mirror each other by name. The third differs, since the onboarding tool ends in Form and the offboarding tool ends in Tickets.